Writing audio-guide scripts for a science museum, a Python developer wants to state in code how much work Claude puts into each exhibit, and isn't sure where in the request that choice belongs.

On the Claude Messages API it belongs in `output_config.effort`. Effort is the parameter that controls how many tokens Claude spends when responding. The Python SDK takes it as a dictionary passed to `client.messages.create`:

```python
client = anthropic.Anthropic()

response = client.messages.create(
    model="claude-opus-5-6",
    max_tokens=4096,
    messages=[
        {
            "role": "user",
            "content": "Write a one-minute audio script about the tide pool exhibit",
        }
    ],
    output_config={"effort": "medium"},
)

for block in response.content:
    if block.type == "text":
        print(block.text)
```

A request that carries no effort value still works: the model's default level applies. For Claude Opus 5.6 that default is `medium`, so this call names the level that the model would have used anyway.